Three real product reviews are all that Oluwaseun has for testing his review-summarizing prompt. Rewording them by hand gives him near copies that reveal nothing new. The Claude Cookbook notebook "Generate synthetic test data for your prompt template" (Python, Claude API) handles this when he passes the reviews as examples to `format_prompt_template_for_synth_evals`, the function that builds the instruction asking Claude for a new test case. With examples present, the instruction tells Claude to use them to get a sense of the statistical distribution they are drawn from. The new example should come from that same distribution, yet differ enough from the supplied ones to provide additional signal. The instruction itself calls this "a tricky balancing act".

```python
template = "Summarize this review: {{REVIEW}}"
examples = [{"REVIEW": "Kettle boils fast but the lid sticks."}]
meta_prompt = format_prompt_template_for_synth_evals(template, examples)
```